**Q: I pushed our enterprise skills out to machines. How can I tell that Claude Desktop's Code tab actually picks them up?**

Run a check with a minimal skill, one whose frontmatter (the metadata in `SKILL.md`) sets only `name` and `description`. Install it at the enterprise skills path on the machine where the session runs, then do the following:

1. Start a new session in the Code tab.
2. Send a message.
3. Type `/` and the first letters of the skill's name in the prompt box.

If enterprise skills are loading, the skill appears in the list. For an SSH session, the test skill belongs on the remote host. For a local session, it belongs on the user's computer.